**Why does `actor` have different keys from one Compliance API activity to the next?**

The `actor` field is a discriminated union: an object whose `type` value tells you which other fields it contains. Read `actor.type` first, then access the fields for that variant. Seven actor types are documented for the Activity Feed:

- `user_actor`
- `api_actor`
- `admin_api_key_actor`
- `unauthenticated_user_actor`
- `anthropic_actor`
- `system_actor`
- `scim_directory_sync_actor`

A `user_actor` carries `user_id` and `email_address`, for example, while an `api_actor` carries `api_key_id`. Don't confuse `actor.type` with the activity's top-level `type`. The first describes who or what acted, and the second describes what happened, such as `claude_chat_created`.